**If my prompt shows Claude a running clock, does that count as a timeout?**

No. Elapsed time shown to the model is a signal: Claude can see it and pace itself, but nothing enforces it. The enforced limit on seconds is a task timeout in your application's code. That one is a stop, meaning it acts from outside the model, which can't see it. For a Claude API task where seconds matter, use both. Append the elapsed time after the newest user message and never rewrite earlier content, so the cached prefix still matches. Before adding the clock, check the target model's behavior, since some Claude models treat harness text inside or straight after a tool result as a possible prompt injection.